A machine with no package mirror of its own can use the one saved by an Owner, provided it's connected to Claude Science with remote control. Watch the terminal while connecting: it reports which mirror is in use and the place to store your login. A mirror doesn't guarantee that public sites are avoided. If, say, the machine's own mirror is unreachable as Claude Science starts, packages may be fetched from public sites.